**Is there somewhere I can adjust how Claude acts in just one Slack channel, without touching the rest of the workspace?**

Yes. Claude Tag, which is Claude working inside Slack, has a Configure page for each channel, and that page is where you tailor how Claude behaves in that one channel. To open it, find any reply Claude has posted in the channel and click the **Configure** link in its footer. The page holds the **Channel instructions** field, the **How Claude participates** setting, and a **Tools and access** tab. It lives on claude.ai, so you need to be signed in to your Claude organization to make edits, and an admin can make it read-only for members.